How to lay out a project, set up the server, register tools, validate input with Zod schemas and handle errors are the questions that arise when writing an MCP (Model Context Protocol) server in Node and TypeScript. Anthropic answers them, with best practices and complete working examples, in the mcp-builder skill's Node/TypeScript MCP Server Implementation Guide in the `anthropics/skills` repository. That document targets projects that already use v1 of the MCP TypeScript SDK, while a separate v2 guide serves new servers.